Four kinds of variation are open to a judge who wants a fresh angle on the last unproved step: an approach not yet logged under 'Tried so far', a logged approach resumed with its partial result spliced in, the hardest step of its own sketch cut out as a standalone claim, or a reported obstruction to beat or turn into a counterexample. An exact further copy of the closing task is also acceptable, as one more independent attempt. Item (c) of the Escalation rule in `/math-proof:siege`, from the math-proof plugin, sets out these choices for the wave's remaining self-contained queries.